**Thinking blocks on the input side of the ledger**

Thinking blocks that are read from the Claude prompt cache are counted as input tokens in usage metrics. A thinking block holds reasoning that Claude produced on an earlier turn and that the application passed back, for example while continuing after a tool result. Any Claude API application that combines thinking with prompt caching should include those cached blocks when it calculates cost or plans a token budget, because leaving them out understates the input.